**Q: We joined during the research preview, and our tunnel page read "This is a beta tunnel." It got compromised. What can I salvage from the old deployment files? (Claude Enterprise MCP tunnels)**

Use new files for the replacement tunnel. Neither the Helm values nor the Docker Compose directory of a tunnel with that banner is reused, and the reason depends on how you deployed.

- **Helm:** Begin with a new `values.yaml`. Chart 3 refuses both the values and the images of chart 2, the research preview's chart.
- **Docker Compose:** Install into a new directory. The old `.env` can hold the old token or key.

This case comes first when you choose files, so the instructions for updating kept Helm values or a kept `.env` don't apply to you.